**`claude_desktop_config.json`**

`claude_desktop_config.json` is the file in which Claude for Desktop's Model Context Protocol (MCP) servers are configured. Its location depends on the operating system:

- macOS: `~/Library/Application Support/Claude/claude_desktop_config.json`
- Linux: `~/.config/Claude/claude_desktop_config.json`
- Windows: `$env:AppData\Claude\claude_desktop_config.json`

You edit it in a text editor. If the file does not exist yet, you need to create it at that path.